Comments on a shared artifact in Claude can be turned into updates by Claude itself. When someone leaves a comment on a doc or tracker made from a chat, a user can ask Claude to make the change right from the comments. Claude can change the content, and it can also change things like the style while leaving the actual content and statuses untouched.